`/cold-start-interview` in the litigation-legal plugin (anthropics/claude-for-legal) tells Claude to explain how to connect any connector that shows as not connected. Its example phrasing uses Box: "Box isn't connected. In Claude Cowork: Settings → Connectors → Add → Box → sign in. In Claude Code: add the Box MCP to your config or via `/mcp`." The example goes on to say that the plugin works without Box, with the user pasting documents, and that connecting it makes document pulls automatic.